**Worked example: one Team plan, three kinds of Cowork use**

An admin on a Team plan saves this Claude Code model allowlist in server-managed settings from the claude.ai admin console:

```json
{
  "availableModels": ["sonnet", "haiku"]
}
```

The list is non-empty and the plan is Team, so claude.ai applies it to Cowork, the agentic-work tab in the Claude Desktop app. An Enterprise organization would see something else: claude.ai stopped applying the list to its Cowork sessions and unified conversations on November 30, 2026, although Claude Code outside Cowork still follows it.

**Dana runs Cowork on her own machine.** Her picker normally hides or greys out Opus, as it does wherever a Cowork session runs. For a session on the user's machine, the list goes no further than the picker. A Claude Code managed settings file would apply here if one were deployed on her machine, since such a file covers a Cowork session when it is present where the session runs.

**Ravi starts a remote Cowork session.** Besides the picker, the server checks his choice and rejects Opus. A managed settings file on his laptop has no effect, because remote Cowork sessions run on Anthropic-managed VMs where that file is absent.

**Mei chats in the new unified Claude experience on Opus.** No check against `availableModels` happens yet. When she asks for code to be run, the conversation moves into a remote Cowork session and normally switches to a listed model without telling her. If she then picks Opus, the pick fails, normally with a message that begins `Your organization's settings don't allow this model here`.